**Q: My MCP server has a "format" prompt that needs to know which document to work on. How does the document's ID get from my client into the prompt?**

It travels in the arguments dictionary. If the "format" prompt on the Model Context Protocol (MCP) server expects a `doc_id` parameter, the client puts a `doc_id` entry in the `args` it passes to `get_prompt`, with "format" as the prompt name. The Python client method is:

```python
async def get_prompt(self, prompt_name, args: dict[str, str]):
    result = await self.session().get_prompt(prompt_name, args)
    return result.messages
```

The server then inserts the value into the prompt. In the example server from the Claude Academy course on Claude with Google Cloud's Vertex AI, the code in `mcp_server.py` interpolates the `doc_id` value between `document_id` tags.